**Choosing the right secret for an incoming MCP event**

A webhook endpoint that handles several MCP event subscriptions has to decide which secret to verify a POST with, and it needs that answer before reading the JSON body. The delivery therefore names its subscription in a header. A value such as `sub_a3f1c8e2b0d49f7e` is the subscription `id`, and the receiver looks up the matching secret from it. In the MCP Events Extension (SEP-3415, 2026-10-05), that header is `X-MCP-Subscription-Id`, an addition specific to MCP and not one of the Standard Webhooks signature headers.